During a tidy-up of a language-learning app's backend, a new hire finds a dated string attached to some outgoing Claude requests. It looks like a leftover from an old experiment, and he opens a pull request to remove it:

```
managed-agents-2026-04-01
```

The string should stay. It is a beta header, the mechanism Claude Platform uses to give developers access to experimental features and new model capabilities before they become part of the standard API. Sending one is how an application opts in.

This particular value is the required header for Claude Managed Agents. The app relies on Managed Agents vaults, which hold each learner's third-party credentials and are referenced by ID at session creation. Vaults are in beta on every model, so the requests that work with them still need the header.